**Q: I assume the coaching flags in Common Room's manager-report skill mark reps who fall below the team average?**

They don't. In the manager-report skill of the partner-built Common Room plugin, a coaching flag (such as a big drop in activity or a growing task backlog) compares a rep only with their own earlier weeks, never with other reps or with the team. Flags are meant for 1:1 prep only, where the report concerns one rep. Each flag must name the number behind it. The skill also has Claude state, one time, that the flags are "prompts for a conversation, not verdicts".